**Two versions of a tool call's input: one to run, one to replay**

An executor may want tool arguments in a cleaner form than Claude produced them. That form is for running the tool, and it must not flow back into the history sent to the Claude API. The replayed `tool_use` block needs its original `input`, because preserved thinking validates earlier `thinking` blocks against the conversation as it stood. When an input normalizer or a `to_dict` conversion changes the stored call, the diagnosis is `tool_use_rewritten` with kind `blocks_modified`.